A staffing agency's developer is tempted to write every possible Claude option into every recruiter channel in Slack, on the theory that an unset option is undefined.

Unset options already have values. Claude Tag settings, which control whether Claude is on in Slack and how it behaves, are inherited by default. A channel takes them from its workspace and from the organization's Slack defaults, and an organization owner sets those defaults in claude.ai. When a channel should follow them, the right step is to leave the setting alone.

Writing everything has a cost, because a workspace change applies only in channels that don't set their own value. Instructions are the exception: a channel's own are added to the workspace's. The developer uses the Claude Tag API, a beta for Claude Enterprise organizations, only for the few recruiter channels that need to differ, and sends just those settings.